To arrive at Total Current Assets in an initiating-coverage model, Claude adds up five rows for each year. Cash & Equivalents comes first, then Accounts Receivable and Inventory, then Prepaid expenses, and finally a catch-all called Other current assets. That ordering is set by the balance sheet template in Step 6 of the Financial Modeling task (Task 2) of the initiating-coverage skill, which Anthropic publishes within the equity-research plugin of its anthropics/financial-services repository on GitHub.